When a program, server, or device seems to refuse the TLS key exchange of a new or updated self-hosted Agent Proxy for Claude Code, you can return the entire proxy to the key exchange used by earlier releases and retry the failing request. The change has to be made on every copy of the proxy and needs a restart. Undo it, with another restart, in two cases: the retry fails anyway, or the other side has come to accept the default. The switch is this environment variable:

```
SELF_HOSTED_AGENT_PROXY_DISABLE_STRONG_TLS=true
```